# Comparison: Three Customers of Assembled Assist

Assembled Assist is an AI agent and copilot for customer support, built by Assembled and powered by Claude. Anthropic's case study of Assembled reports results for three customers. CSAT in the table refers to measured customer satisfaction.

| Customer | Period | Automation | Other reported results |
|---|---|---|---|
| Thrasio | Not given | Over 50% of support tickets automated | Nearly $2m in cost savings; 50% decrease in full resolution time |
| Honeylove | After 5 months | Not given | Solves per hour up 54%; escalations down 20%; CSAT for AI-powered responses up 18% |
| A leading consumer software company (unnamed) | First two weeks | Planned: at least 25% of all support tickets | Material improvement in average handle time per case and in CSAT |

The three entries are different kinds of evidence. Thrasio's numbers describe automation already achieved, together with the savings and faster resolution that it led to. Honeylove's describe productivity and efficiency, and its CSAT gain applies specifically to AI-powered responses. For the unnamed software company, the improvements carry no figures, and the 25% was a plan tied to a company-wide growth push, not a result.

Separately from these named and unnamed examples, the case study gives headline results for Assembled Assist with Claude. Customer satisfaction rose by 20% while support spend fell. Escalations dropped by over 50%, and cases solved per hour improved by more than 30%. Over 50% of cases were automated while customer satisfaction was maintained at 90%+. These headline figures are not attributed to a particular customer.